Jamal, a new operations hire at a small brewery, wants Claude to search the company's Outlook and OneDrive. He picks his work account, and an error tells him an administrator must grant app permissions. Trying again gives the same result.

This is what happens when a member tries Claude's Microsoft 365 connector before admin consent has been granted. For work and school accounts, every Microsoft Entra tenant needs a one-time consent, and the connection fails until a Microsoft Entra Global Administrator approves the permissions.

Jamal should contact that administrator. If they have a Claude account, they can click "Connect" on Microsoft 365, authenticate, and accept the permissions with the box checked to grant access on behalf of the whole organization. Manual setup in Microsoft Entra ID is the other route. On Team and Enterprise plans, a Claude organization owner must also enable the connector.